# Migration Note: Web Fetch When Moving from the Messages API to Managed Agents

**What stays the same.** In both products, the web fetch tool lets Claude pull in the complete content of particular webpages and PDF documents. The feature's status is stable.

**How activation differs.** A Messages API request has web fetch only when its `tools` array carries a `web_fetch` entry, such as `{"type": "web_fetch_20260318", "name": "web_fetch"}`. Managed Agents reverses the default, since web fetch is already switched on in the agent toolset. A team that left the tool out of its Messages API requests will therefore find it active after the move.

**What does not carry over.** Three settings are absent from web fetch in Managed Agents: `max_uses`, `citations` and `cache_control`.

**Why the default needs a second look.** Web fetch creates a risk of data exfiltration wherever Claude handles untrusted input next to sensitive data. It belongs only in trusted environments or in work on non-sensitive data. The tool restricts which URLs can be fetched, but some risk survives those restrictions.

**Mitigations to re-examine.** Four measures address exfiltration through web fetch:

- Turning the tool off completely.
- Capping the number of fetches in a turn with `max_uses`.
- Confining fetches to known safe domains with `allowed_domains`.
- Setting `url_sources` so that client-side tool results stop counting as a source of fetchable URLs.

An application that depended on the second measure loses it in Managed Agents, where `max_uses` is unavailable. The cap also has an exception with Resumable Messages, which are in beta: a turn continued with a resumption token can go past `max_uses`.